More than 3 days without a signature is the point at which Anthropic's business-pulse skill flags a DocuSign envelope, and it identifies each such envelope by name rather than only counting it. To find them, the skill has Claude request envelopes in sent status through the `getEnvelopes` tool. The check belongs to the Small Business plugin and runs only for businesses that have the DocuSign connector available.